**Can I list our company's internal MCP server in the official MCP Registry so coworkers can find it?**

The official MCP Registry (in preview) does not support private servers, which it defines as servers accessible only to a narrow set of users. That rules out a server on a private network, like `mcp.acme-corp.internal`. It also rules out one installed from a private package registry, like this:

```
npx -y @acme/mcp --registry https://artifactory.acme-corp.internal/npm
```

The recommended route for publishing private servers is to host your own private MCP registry and add them there. Note that the official registry's codebase is not designed for self-hosting, and its maintainers can't support that use.